At a logistics startup, security lead Mei has watched developers tune out earlier scanners because too many warnings turned out to be harmless. She hesitates to add another pull request bot unless she can control what it reports.

The Claude Code security review GitHub action, which reviews pull requests automatically when they are opened, gives her that control. It applies customizable filtering rules to reduce false positives, meaning warnings about code that is not really vulnerable. Mei can also tailor the action to her team's security policies in two further ways: by setting specific rules for her codebase, and by adjusting sensitivity levels for different vulnerability types, such as SQL injection or cross-site scripting (XSS).

Instructions for installing and configuring the action are at https://github.com/anthropics/claude-code-security-review.